`stop_reason === "refusal"` on a turn of the Claude TypeScript SDK's beta tool runner is a signal to break out of the loop. A refusal can cut a `tool_use` block off in the middle of its input, so the tools from that turn should never run. In streaming code, the check goes right after `finalMessage()`.

```typescript
for await (const messageStream of runner) {
  const message = await messageStream.finalMessage();
  if (message.stop_reason === "refusal") break;
}
```